Rafael, a freelance developer, turned on auto mode in Claude Code and no longer gets asked to approve each tool call. Yet Claude still announces that the work is finished and waits, sometimes with items left on his checklist.

Auto mode on its own approves tool calls within a single turn. It doesn't start a new turn, and Claude stops when it judges the work done. The missing piece is `/goal`, which sets a completion condition and adds a separate evaluator that checks the condition after every turn. A fresh model decides completion, rather than the model doing the work.

The two features are complementary: auto mode removes per-tool prompts, and `/goal` removes per-turn prompts. Rafael stays in auto mode and adds a goal:

```text
/goal all acceptance criteria in the design doc hold and npm test exits 0
```